A payments dashboard team has one engineer who syncs Claude Managed Agents definitions from his laptop whenever someone reminds him. They want pull requests to show what would change and merges to make it happen.

`ant apply` (Anthropic CLI, `ant` 2.18.0 or later) fits in the CI of their own repository. The job runs from the directory holding `claude-lock.json`, normally the repository root. It names the resource directories the project has, because walking `.` would also apply look-alike files elsewhere in the repository.

```sh
# on pull requests
ant apply --dry-run agents environments

# only on push to the default branch
ant apply --yes agents environments
```

The dry run prints the plan and changes nothing. On the default branch the merge is the approval that `--yes` expresses. Afterwards the job commits `claude-lock.json`, which records resource IDs so the next run updates the same resources.